**Token validation by MCP servers**

Access token validation is a mandatory duty of a protected Model Context Protocol (MCP) server, which acts as an OAuth 2.1 resource server under the 2026-07-28 authorization specification for HTTP-based transports. The server MUST validate tokens as OAuth 2.1 Section 5.2 describes. It MUST also confirm, according to RFC 8707 Section 2, that the token was issued specifically for it as the intended audience. A failed validation MUST be answered using the error handling in OAuth 2.1 Section 5.3, and an invalid or expired token MUST receive HTTP 401.